The storage destination for your Cloud Storage bucket can't be deleted once a workspace on Enterprise Frontier Safeguards (beta) uses the bucket. On Claude Models on Google Cloud (Anthropic managed), that use also ties the bucket to the organization, and the tie should be treated as permanent. Talk to your Anthropic account team first in three cases:

- before you move to another bucket
- before you connect another bucket after the Claude Console refuses yours
- before you save, if **Safety Case and Transcript storage** isn't shown